A connector lets Claude work directly with one of a person's systems. The person adds a connector for each tool they want Claude to use, and they control the permissions and access. The "Write in my voice" workflow in Claude Cowork, which builds a writing profile from sent messages, runs almost entirely through connectors.